**Why Cowork turns on in Claude Desktop v4.4212.0 despite `coworkTabEnabled: false`**

On Claude Desktop v4.4212.0, released 2026-10-29, Unified Claude can open with Cowork on although the configuration sets `coworkTabEnabled` to `false`. It happens at launches after 12:00 PM PT (20:00 UTC) on November 10, 2026, and at the same time `chatTabEnabled` and `chatAdvancedFileAnalysisEnabled` stop having any effect. In 4.29 the same switch was limited to deployments that already had Cowork on. The cause, flagged as a breaking change, is a `desktopHome` key left unset, which the app reads as `standard`.